Billing for a Claude prompt cache pre-warm, the `max_tokens: 0` Messages API call that loads a prefix before users arrive, follows the rules of any other request. If the prefix is not already cached, the call incurs a cache write charge. On the output side, zero tokens are billed because none are generated. To confirm that a write took place, read `usage.cache_creation_input_tokens` in the response.